**How long do I keep the old inference credential alive after rotating it on our bootstrap server?**

*We push gateway credentials to Claude Desktop from a bootstrap server. Can I revoke the old one as soon as the server starts returning the new one?*

No. A bootstrap server (the HTTPS endpoint you host that returns each user's Claude Desktop configuration as JSON) can hand out a new inference credential right away, but a changed inference credential takes effect on a device only after the app restarts. Keep the previous credential valid until your whole fleet has relaunched. That includes devices that are switched off during the rotation: for those, the old credential should stay valid until their next launch.